**Eight blank rows for student strategies**

Eight blank rows under the headers Student, Strategy seen and Next step form a table to fill in for a math lesson:

```
fill_table headers=[Student, Strategy seen, Next step] blank_rows=8
```

The table follows `from_shared:look_fors` in a section titled "Look-fors". Before it comes "How to use this", a paragraph of instructions. After it come "Anticipated challenges", which pulls `from_shared:misconceptions`, and "Exit-ticket sort", which pulls `from_shared:exit_ticket`. Together the four sections form the `id: "observation_template"` document of the `k12-lesson-plan-creation` skill in Anthropic's k12-teacher-skills repository.